A `user.interrupt` carries no meaning for the agent in a Claude Managed Agents session. The agent does not see it as a message. It simply halts wherever it was in the task, with no explanation of why. Any new direction, such as "skip the tests and fix the import error first", has to arrive in a follow-up `user` event sent after the interrupt.